**I'm upgrading the Zoom Meeting SDK React Native wrapper. My assumption is that option names and the numeric codes I get back stay fixed, so I can skip checking them. Is that safe?**

No. The version drift guidance in the Zoom plugin, a partner-built Claude plugin in Anthropic's knowledge-work-plugins repository, advises against both assumptions. It says to reconfirm option names on each wrapper upgrade, so the check is repeated every time and is never a one-time task. It also says to treat returned numeric meeting codes as versioned behavior, meaning that they belong to the version in use. Its stated reason for both points is that the wrapper and the native SDKs evolve.